**Detecting a paused share, a content change or an audio share in Zoom on Windows**

Pauses, content type changes and audio sharing each have their own status value in the Zoom Meeting SDK. The partner-built Zoom plugin's Windows guide, in the anthropics/knowledge-work-plugins repository, maps a paused share to `Sharing_Pause` and a resumed one to `Sharing_Resume`. A change of content type is `Sharing_ContentTypeChange`. Starting an audio share is `Sharing_SelfStartAudioShare`, and stopping it is `Sharing_SelfStopAudioShare`. These names are members of the enum `SharingStatus`.

```cpp
case Sharing_Pause:
    std::cout << "Sharing paused" << std::endl;
    break;
case Sharing_Resume:
    std::cout << "Sharing resumed" << std::endl;
    break;
```